**Path depth and length limits in plugin uploads**

*Our plugin has some deeply nested reference folders, and the archive wraps everything in one folder. Does that outer folder count against any limit?*

It counts against two. In uploads to the Plugins API (Claude Enterprise organizations only), a path can be at most 12 levels deep, and the count includes both the file name and a top-level folder wrapping the archive. A path such as `wrapper/skills/changelog/SKILL.md` is therefore four levels.

A path can be at most 472 characters long, again including the wrapping folder. A single file name is capped at 255 characters.

If you are just over the depth or length limit, dropping the wrapper helps, since it is optional. An upload past these limits is refused with `400`, whether it creates a plugin or a version.